**Does it matter where I create my Claude Compliance API key, claude.ai or admin.claude.com, if the goal is deleting projects?**

For projects in the new projects experience, it decides how far the key reaches. A Compliance Access Key created in claude.ai after June 2026 deletes them only in the organization it was created in. Keys created at admin.claude.com, and most older keys that work across all organizations, can delete them in any organization under your parent organization. Wide reach isn't a guarantee, though. An organization's compliance settings can still refuse the delete with a 403, for example `organization_requires_own_api_key`, which calls for a Compliance Access Key covering only the project's organization.